`workspace_id` selects the workspace in one case on the Claude API, starting with version 0.2.0 of the Anthropic Terraform provider (beta). The case is an API key that isn't scoped to a workspace, which then acts in the workspace that `workspace_id` names. Admin API keys are excluded. This is the exception to the general rule that the credential chooses the workspace.